**What is `between_tools`, and which Claude models take it?**

`"between_tools"` is a thinking type in the Claude API, and Claude Sonnet 5.5 is the only model that accepts it. It is how that model turns thinking off, filling the role that `"disabled"` has on models such as Claude Opus 5 and Claude Haiku 5.5. Effort must be `high` or lower in the same request:

```json
{
  "model": "claude-sonnet-5-5",
  "thinking": {"type": "between_tools"},
  "output_config": {"effort": "high"}
}
```

With this setting, Claude Sonnet 5.5 does no thinking before it responds, though the short updates it writes between tool calls still arrive as `thinking` blocks. Any other model rejects the value with a 400 error.